A district technology trainer is writing a handout on what happens right after a teacher uploads a lesson and asks for leveled versions. He wants to list the groundwork that comes first.

In the `k12-lesson-differentiation` skill from Anthropic's anthropics/k12-teacher-skills repository, that groundwork is Step 0, titled "Route (silent, before anything else)". It directs Claude through four checks:

1. **Subject:** detect math, ELA, science or social studies, and read the matching reference file.
2. **Curriculum:** determine whether Illustrative Mathematics or OpenSciEd is confirmed.
3. **Connector:** check whether the Learning Commons Knowledge Graph tools are available in the conversation.
4. **State:** scan the conversation and any uploaded lesson for signs of the teacher's state.

These results shape later work, such as the path that Step 2 takes. One case does produce a question: a social studies teacher whose state is not found is asked for it.